For a school debate-prep app, the developer shows students the raw material behind each brief. A teammate's background job wants none of that material. They ask whether they can choose what comes back, and from which tool version.

The choice is `response_inclusion`, a parameter of Claude's web search tool that requires `web_search_20260318` or later. It governs how search result blocks appear in the Messages API response when a completed code execution call in that same response consumed the result. That happens with dynamic filtering, where Claude's code filters results before they reach the context window.

The default is `"full"`, so the student view needs no setting:

```json
{"type": "web_search_20260318", "name": "web_search"}
```

The background job adds `"response_inclusion": "excluded"` to drop those blocks. Results from direct calls, or from code execution calls that paused before completing, always come back in full.